A board-game rules helper resends the same long rulebook to the Claude API on every turn, and its developer says the repeated text never seems to be reused from one call to the next. She suspects her own code is to blame but can't say where.

When someone reports that prompt caching isn't working, or suspects the code changes earlier turns, `/claude-api latency-optimize` begins by reading the loop that makes the calls. It checks two things. The first is whether a cache breakpoint is set. The second is whether anything edits, trims or reorders earlier messages, `system` or `tools` between calls. It then reports what it found. If something changes them, it says where and offers `/claude-api preserved-thinking-migration` once. If nothing changes them, it says so plainly, and that finding is a valid result.